**Filtering on `ev.type`, `file_path` and `ev.name`**

Three fields select the events for one file in a Claude Managed Agents (beta) session log. `ev.type` must equal `"agent.tool_use"`, the file name must appear in `str(ev.input.get("file_path", ""))`, and `ev.name` then tells you which tool ran. A Python loop with the Anthropic SDK skips everything else first and branches afterward:

```python
BETAS = ["managed-agents-2026-04-01"]
for ev in client.beta.sessions.events.list(session.id, limit=1000, betas=BETAS):
    if ev.type != "agent.tool_use" or "brief.md" not in str(ev.input.get("file_path", "")):
        continue
    if ev.name == "write":
        ...
    elif ev.name == "edit":
        ...
```